**Q: One paragraph in a Claude Academy lesson has me stuck. Do I have to copy it and paste it into a Claude chat?**

There's no need to copy anything. Select the text directly in the lesson, and a toolbar appears with three options. Click "Visualize" to turn the passage into a diagram, "Quiz me" to test yourself on it, or "Ask Claude" to ask a question.

On a Team or Enterprise plan, this works after an owner has turned on the Claude in Academy organization setting and you've signed in to Claude Academy with your account in that organization. On Free, Pro, and Max plans, Claude is usable in Claude Academy without an admin turning it on.